Rafael administers identity systems for a university. He is registering the campus token service with the university's Anthropic organization and needs to decide how Anthropic will get the keys that the tokens are signed with.

In the Anthropic Terraform provider (public beta), the `anthropic_federation_issuer` resource registers an external OIDC identity provider, and its optional `jwks` attribute sets how signing keys are obtained. JWKS stands for JSON Web Key Set. The default is OIDC discovery. Three nested options exist:

- `discovery` holds settings for OIDC discovery.
- `explicit_url` takes a `url`, the JWKS endpoint.
- `inline` takes `keys`, a string of inline JWK objects.

If discovery suits the campus service, Rafael can leave `jwks` out when he creates the issuer. If he wants to name the key endpoint himself, he sets `jwks.explicit_url.url`. To supply the keys directly, he sets `jwks.inline.keys`.